A subtitle-translation service posts a green tick in team chat as soon as a reviewer's findings on some flagged messages finish uploading. The developer who wrote that bot suspects the tick proves only that the upload worked.

That suspicion is correct. In Enterprise Frontier Safeguards, a beta on Claude Platform, a Safety Case is Anthropic's request that a team investigate a set of messages, delivered as a JSON file under `review-cases/` in the team's Case bucket. Its `status.type` field holds `open` until Anthropic reads a valid response file, at which point Anthropic rewrites the Safety Case file with `closed`. The bot should therefore re-download that file and watch `status.type`, then read `status.reason` after a close. Anthropic reads responses on a schedule, so the change can take a day. In Google Cloud Storage, paths start with a folder named after the Anthropic organization ID.